`enforcement_status` and `external_user_details.account_status` are separate fields on a Claude Platform user profile. The first summarizes the open restrictions or bans that Anthropic has placed on the profile, while the second records your own decision about the account. Anthropic sets both `enforcement_status` and `enforcement_actions`, so the API returns a `400` if a create or update request includes either of them.